**Detecting a failed run with the Claude API code execution tool**

*How do I tell whether the code Claude ran actually worked? Parse the explanation text?*

Look at the result block instead. Output from running code arrives in a `bash_code_execution_tool_result` block, and its `return_code` tells you whether the run succeeded or failed.

File operations are reported separately. Declaring the code execution tool gives Claude two capabilities: `bash_code_execution` for shell commands and `text_editor_code_execution` for creating, viewing and editing files. Results of those file operations come back in `text_editor_code_execution_tool_result` blocks. So when you walk through the response, check `return_code` on the bash results to learn how a run went, and read the text editor results to see the outcome of file work.